**I've gone through the bill, card, expense and account features. What other tools does the Light connector give Claude?**

The Claude marketplace listing for Light, the finance platform, names several more. Three refer to files and documents: `attach_files`, `list_documents` and `read_documents`. The list also has `create_support_ticket`, `get_batch_operation_status` and `google_search`. A further three have "skill" in their names: `load_skill`, `delete_user_skill` and `delete_system_skill`. They sit in the same tool list as finance tools such as `search_bills` and `get_card_details`, and they belong to a connector that, according to the listing, lets Claude work with your Light data on your behalf, scoped to your account and permissions.